A Claude application with no eval can still be timed, but nothing shows whether a faster version answers as well as the current one. A change is called a win only once an eval shows that quality held and a measurement shows that the wait fell, so such changes stay proposals. To keep that gap visible, the `/claude-api latency-optimize` workflow marks those timings "quality not checked", and it does not ask the developer how much quality may drop.